**Thinking outside the Messages API**

On the Claude API's Messages endpoint, a developer controls Claude's reasoning with the `thinking` request field. Its `type` selects a mode. With `"adaptive"`, known as adaptive thinking, Claude determines whether to think and how much. With `"enabled"`, known as extended thinking and now deprecated, Claude thinks against a token budget given in `budget_tokens`. Two other ways of reaching Claude treat this setting differently.

The first is the OpenAI SDK compatibility layer. A request sent through it with the thinking `type` set to `"adaptive"` fails with a 400 error. A value that is valid on the Messages endpoint is therefore not automatically valid there, and adaptive thinking can't be requested with that value on the compatibility endpoint.

The second is Claude Managed Agents. Here the question of which value to send doesn't arise, because an agent has no `thinking` field. Managed Agents chooses the configuration itself, and the choice depends on the model. Adaptive thinking is the rule. Claude 4.5 models are the one exception: for them, Managed Agents runs extended thinking, and the budget is a fixed amount that the developer has no way to adjust.

The three surfaces differ in who decides. A Messages request carries the developer's own `thinking` value, within what the chosen model accepts. A request through OpenAI SDK compatibility carries a developer's value too, but `"adaptive"` is rejected. A Managed Agents session leaves the decision to the platform.